**`last_poll_at` in a runner's `/healthz` response**

`last_poll_at` is a field in the `/healthz` response of a Claude Code self-hosted runner. It helps confirm that a runner registers through the self-hosted Agent Proxy (public beta), a check that applies unless the runner registers directly. From your own shell, check that the field shows a time. For a runner that started with direct API access closed, a time shows that it polls through the proxy. Check an on-demand runner while its session runs.